An append-only `messages` list, a `system` prompt and `tools` that stay fixed from first turn to last, and assistant turns echoed back unaltered with all blocks in the same order: these are habits that hand-built Claude API requests need on Claude Fable 5.2 and Claude Mythos 5.2. Code that changes, reorders, or removes earlier messages, or breaks another of these habits, should be tested ahead of the model switch. The mechanism behind the rules is the prefix check, which answers changes ahead of a thinking block with a 400 error.